`ECONNABORTED` is the Axios error code that `handleApiError`, the error-message function in the mcp-builder skill's Node/TypeScript MCP server guide, treats as a timeout. When an `AxiosError` has no response and carries this code, the function returns "Error: Request timed out. Please try again." Errors matching no branch fall through to an "Unexpected error occurred" message. The guide, in anthropics/skills, serves only projects already on v1 of `@modelcontextprotocol/sdk`.

```typescript
    } else if (error.code === "ECONNABORTED") {
      return "Error: Request timed out. Please try again.";
    }
  }
  return `Error: Unexpected error occurred: ${error instanceof Error ? error.message : String(error)}`;
```